# Admin questions for the day after the Claude Enterprise seat migration

These answers apply once Anthropic has converted an organization's Standard and Premium seats to the single Claude Enterprise seat.

**Do I have to reissue seats?**
No. Seats convert in place. You do not send invites again, and you do not remove seats by hand and add them back.

**Why does billing show a seat name I haven't seen before?**
Billing line items adopt the new Claude Enterprise seat name. Seat type labels change in the same way, from Standard or Premium to Claude Enterprise.

**What should I verify?**
Three pages in Organization settings are worth a visit:

- **Billing:** confirm that the number of Claude Enterprise seats matches what you expect.
- **Members:** spot-check that users hold the Claude Enterprise seat.
- **Usage:** verify that org-level and individual spend caps carried over.

**We provision users from our identity provider through SCIM. Is there more to check?**
If group mappings are enabled, yes. The SCIM group mapping labels may need updating after the conversion, so confirm that group assignments reference the new seat type.

**What should I tell employees?**
Ask them to log out of Claude and log back in after the migration is complete. Doing so refreshes the experience and makes sure legacy settings are not cached.

**Does that request include admins?**
It covers all employees. The Primary Owner and Owners should log out and back in just as Users do.